Brand Voice, a plugin in the Claude marketplace, lists consistent AI-generated content across teams as one of its use cases. The listing describes a marketing or sales team that uses Claude to generate emails, proposals and posts without shared guidelines, so that every person's output sounds different. It says that Brand Voice gives everyone on the team the same guardrails, which keeps the content consistent regardless of who is prompting.